**Q: I'm new to Claude and keep seeing the names Opus, Sonnet and Haiku. Are these separate products, or what's going on?**

They are Claude's three model families, and each one is optimized for a different priority. What separates them is how they balance intelligence, speed and cost. Claude Opus delivers the highest intelligence, with moderate latency and a higher cost. Claude Haiku is the fastest and is tuned for speed and cost efficiency rather than maximum intelligence. Claude Sonnet sits between the two with a balanced mix of all three qualities. Picking a family comes down to deciding whether your application most needs intelligence, speed or a balance.